**Q: Why does Claude Code treat a file on our file server differently from my local files? It's only reading.**

Reads from a network path get their own permission check when Claude uses file-reading tools such as Read, Grep, and Glob. Claude Code counts a path as a network path if it can reach another computer. On Windows that means a UNC path like `\\server\share\file`; on macOS and Linux it means a `/net` automount path like `/net/fileserver/notes.txt`.

The reason is that the lookup itself has side effects. Resolving such a path can contact the host named in it, and on Windows that contact can hand your credentials to the host. A read that looks harmless can therefore involve another machine, which is why it is checked separately.